Only one client slot is free on an MCP tunnel in Claude Enterprise that runs a single default Helm install. The tunnel allows three tunnel clients, meaning pods and hosts across every install, and the default install takes two of them. When you deploy a second install next to it to move to a new certificate option, fill that remaining slot and no more by setting its `gateway.replicaCount` to `1`.